No error is raised when a Claude API request loses its refusal coverage because a cached setting or shared flag has drifted. Picture a worker process that reads such a value, now out of step with what the team intended: its request is sent uncovered, and a safety classifier's refusal isn't retried on another model. The best practice that avoids this silent gap is to set fallback on the request.